"Your admin needs to grant you access" appears on the Claude for Outlook setup screen when the organization requires each person to be assigned to Claude and the user is not assigned yet. The user selects "Copy request for your admin" and sends the copied text to the Microsoft 365 administrator. Once the administrator has made the assignment, the user selects "I've been assigned".